**Q: Someone in my lab said the PROTAC example in Anthropic's problem inversion reference is a case where the fallback goal ended up mattering more than the original. True?**

Yes, that is how the reference presents it. The Problem Inversion Strategies reference in the Bio-Research plugin uses the PROTAC story, drawn from lectures, to illustrate Comparable Goal Substitution, its strategy of replacing an unreachable goal with an equally valuable one. Goal A, which failed, was to degrade a specific therapeutic target. Goal B, which was achieved, was to map which kinases are degradable. The reference judges B to be more impactful because it yielded a general principle along with method validation. It also records an important discovery from the work: target engagement does not equal degradation.